Priya is in-house counsel at a logistics company. Several times a week someone asks her what the legal team decided about a contract clause or a feature months ago, and she digs through old memos to rebuild the answer from scratch.

The Legal plugin for Claude Cowork addresses this with a skill called `/brief`, which ships already built, so Priya doesn't have to write it herself. The skill is built on how a working legal team uses it. It knows where past decisions live and how reviews are structured, and it writes back what was concluded with a citation for every claim. Priya adds the Legal plugin, points it at her sources, and tells Claude to tailor `/brief` to her team. From then on, an answer about an earlier decision arrives with links she can follow to check each statement.